# Choosing Where to Configure OpenTelemetry in the Anthropic TypeScript SDK

Tracing of Claude API calls from TypeScript can be controlled globally, per client, or per call. Pick the level that matches the decision you are making.

**Use global registration for the basic setup.** Register a tracer provider (the OpenTelemetry object that produces spans) with `trace.setGlobalTracerProvider(provider)`, where `trace` is imported from `@opentelemetry/api`. Do it before the first call to be traced. A client created as plain `new Anthropic()` then yields spans for calls like `client.messages.create`.

**Use the client option to hand a client a provider or a content mode.** The constructor accepts an `openTelemetry` object. Its `tracerProvider` field takes a provider explicitly, and the content mode goes in `traces.contentMode`:

```typescript
const client = new Anthropic({
  openTelemetry: { tracerProvider: provider, traces: { contentMode: "content" } },
});
```

**Use `false` to exclude a client.** The same option name accepts a boolean `false`, which switches OpenTelemetry off for that client:

```typescript
const quietClient = new Anthropic({ openTelemetry: false });
```

**Use request options to label a single call with a conversation ID.** Request options are the second argument to the method, separate from the request body that carries `model`, `max_tokens` and `messages`:

```typescript
const message = await client.messages.create(
  { model: "claude-opus-5-6", max_tokens: 1024, messages: [{ role: "user", content: "Hello, Claude" }] },
  { openTelemetry: { conversationId: "conv_42" } },
);
```

The key `openTelemetry` therefore appears in two places. On the constructor it carries the provider, the content mode, or `false`. In the request options of one call it carries `conversationId`.